An outdated verifier can make all new events in the beta Access Transparency transparency log fail at once, each with an inclusion proof that misses the signed root hash, because the release cannot rebuild the newest leaf version. Exclude that cause first. If it is not the explanation, or the failure is of any other kind, you have a security finding, not a transient error. Preserve the state file and output, then contact your Anthropic account representative or Anthropic support. This procedure applies to `axt-verify` exit status `1`.